**Q: What fields do I actually get in the TRES Finance Transaction Ledger export? I'm deciding whether it can feed another system we run.**

Feeding downstream systems is one of the uses that the TRES Finance report catalog lists for the Transaction Ledger report (API type `BASIC_RAW_TRANSACTIONS`). Its key columns are Timestamp, Sender Address, Receiver Address, Token Amount, Fiat Value, Classification, Chain, TX Hash, Wallet Name, Sub Type and Is Internal. The catalog's other listed uses are daily transaction monitoring, sharing transaction data with external parties and filtered ledger exports. If the receiving system needs cost basis as well, the related Realized Gains & Losses report adds it.